**Coping with a webhook address that keeps changing**

To keep a Zoom Team Chat app flexible when its webhook address shifts, the address can come from the environment variable `WEBHOOK_URL`, with a placeholder as the fallback:

```javascript
const WEBHOOK_URL = process.env.WEBHOOK_URL || 'https://YOUR_PUBLIC_WEBHOOK_URL/webhook';
```

A persistent address is also possible through an ngrok auth token, though that option is paid. Both suggestions come from the Zoom plugin's Team Chat troubleshooting guide in anthropics/knowledge-work-plugins, which offers them because ngrok's free plan gives a new URL on each restart. The guide files the problem under "ngrok URL changes every restart".